With `text_editor_20250728` in the `tools` array of a Messages API request, Claude can view, create and edit text files. On Claude 4.7 and later models, and on Claude Mythos Preview, this text editor tool version needs 974 input tokens beyond the base tokens. The Python SDK call below uses `claude-opus-5-6`, so the 974 figure applies:

```python
client = anthropic.Anthropic()

response = client.messages.create(
    model="claude-opus-5-6",
    max_tokens=1024,
    tools=[
        {
            "type": "text_editor_20250728",
            "name": "str_replace_based_edit_tool",
        }
    ],
    messages=[
        {
            "role": "user",
            "content": "Can you check my utils/helpers.py file for any performance issues?",
        }
    ],
)
```